A youth soccer league posts fixtures on a website, while its referee assignments live in a desktop program. A volunteer planned two scripts with a text file passed between them. One Claude request can cover both halves, because the Python SDK's tool runner accepts the browser toolset and the computer toolset together (both are in beta).

```python
with (
    MyBrowser(backend, url_policy=url_policy) as browser,
    MyDesktop(display, confirm=confirm) as desktop,
):
    runner = client.beta.messages.tool_runner(
        model="claude-opus-5-6",
        max_tokens=1024,
        tools=[browser, desktop],
        messages=[
            {
                "role": "user",
                "content": "Copy the heading on example.com into the open text editor.",
            }
        ],
        stream=True,
        run_tools_eagerly=True,
    )
    for stream in runner:
        print(stream.get_final_message())
```

`MyBrowser` and `MyDesktop` are driver classes that the developer supplies. The browser gets a URL policy, which the SDK calls before each `navigate` to a URL. The desktop gets a `confirm` callable, which approves or refuses each call. TypeScript passes the pair as `tools: [browser, desktop]`.